**The `hello.txt` check for self-hosted sandboxes**

The `hello.txt` check verifies where a Claude Managed Agents (beta) agent ran its tools. You send the session this task: write the output of `uname -a` to `hello.txt` in the working directory. Afterwards, you read the file on the host of your worker, the process that runs tool calls locally. The paths below assume a working directory of `/workspace` on Linux and `~/workspace` on macOS:

```bash
# Linux
cat /workspace/hello.txt

# macOS
cat ~/workspace/hello.txt
```

Contents that describe that host's own kernel show the tool calls executed there.